**A small bug reported in Slack**

A designer reports a broken link in the `#web` channel. Mateo, the developer on duty, would normally stash his work, switch branches, make the one-line fix and push. He would like to hand it off from the thread instead.

Claude Tag handles code work from Slack. When Mateo tags `@Claude` with the fix he wants, Claude clones the GitHub repository into the session's sandbox, an ephemeral cloud environment built for that thread. It edits the files there and pushes the changes back to GitHub as a branch or a pull request.

The editing happens in the sandbox, so Mateo's local checkout is not involved. For code work the result is usually a draft pull request opened under the Claude GitHub App, with the link posted in the thread for him to review.